**Q: Designing a database table to track Claude token spend. Are two columns, input and output, enough?**

Two won't cover it if you use prompt caching. Anthropic's model pricing has five token categories for each Claude model, all quoted in USD per MTok (million tokens):

1. Base input tokens
2. 5m cache writes: writing a prompt prefix to the 5-minute prompt cache
3. 1h cache writes: writing a prompt prefix to the 1-hour prompt cache
4. Cache hits and refreshes: reading a prompt prefix from the cache
5. Output tokens

A sixth column for refreshes isn't needed. Reading a cached prefix also refreshes it, so hits and refreshes carry a single rate. For Claude Opus 5.6, the five rates in that order are $4, $5, $8, $0.20 and $20 per MTok.